**Reusing earlier turns with no per-turn edits**

A language-practice chat resends its whole history to the Claude API on every message. With block-level markers, the code has to tag the last content block of the newest turn each time. There is a simpler route: let the system keep the breakpoint on the last cacheable block and shift it ahead as the dialogue lengthens. That route is automatic caching, requested through a single top-level `cache_control` field, and it is the sensible default for multi-turn conversations wherever the model and platform support it.